**Q: How do I apply least privilege to a Claude Code or Agent SDK agent? A checklist would help.**

Least privilege means giving the agent only the capabilities that its particular task calls for. Four kinds of resource can be narrowed when you need it:

- **Filesystem:** mount just the directories the task uses, and make them read-only where you can.
- **Network:** route traffic through a proxy that permits only specific endpoints.
- **Credentials:** let a proxy inject them into requests, so they aren't exposed to the agent directly.
- **System capabilities:** if the agent runs in a container, drop its Linux capabilities.